**Q: Our board will ask how we keep our community's trust if we adopt AI. What safeguards does Anthropic point to for Claude for Nonprofits?**

Anthropic's Claude for Nonprofits page lists four, under the heading "Safe for the people you serve." They are advanced permissions, no training on data by default, security compliance, and decisions that stay with the nonprofit's own team. Anthropic presents these as the way an organization keeps the trust its community places in it. When reporting the data point to a board, keep Anthropic's qualifier: the statement is that an organization's data isn't used to train Anthropic's models by default.